**Timeline of a close with month-end-prep**

This sequence follows the month-end-prep skill in Anthropic's Small Business plugin, from its first check to its last message.

**Before data is pulled.** The skill tells Claude to confirm that the books are still open. A month that has been filed is never reconciled.

**During reconciliation.** Claude raises flags but does not void or modify any ledger transaction directly. Corrections are made in the ledger by the owner.

**Step 8, the files.** After the owner's sign-off at Step 6 and the P&L narrative in Step 7, Claude exports the close packet:

```
close-packet-[YYYY-MM].xlsx
close-packet-[YYYY-MM]-summary.pdf
```

Both go to the Desktop unless the user names another path, and Claude confirms the locations. The PDF is a single page headed by the month and business name. It gives revenue, gross margin % and net income, the Step 7 narrative, and the number of open action items if any remain.

**Step 8, the page.** Claude also delivers the close as a page, following the `Output preference` in the `## Business context` block and never defaulting to a markdown file. The default is an HTML visual artifact in the house style, which supplements the chat summary and files. A "Best for skill" preference gets the same artifact, because the close is reviewed on screen before the accountant receives the packet.

**Step 9, the follow-up.** One line states what closed and what is still open. Claude then offers the most relevant next step and at most two others. The options are "Cash forecast" (`cash-flow-snapshot`), "Build me a report" (`report-builder`) and "Taxes" (`/tax-prep`). The tax offer applies when quarter or year end is near and only when the business context's Country is US, because its tax math is US federal. An offer declined earlier in the session is not made again.